**Pricing and sizing an image edit in the QuickDesign CLI**

To price an edit, the QuickDesign skill (the `quickdesign` plugin in anthropics/claude-plugins-community) multiplies a base of 2 by a resolution multiplier and by the image count. The multiplier is 1.5× at `0.5K`, 2× at `1K`, 3× at the default `2K`, and 4× at `4K`. To shape the image, it picks whichever of `1:1`, `9:16`, `16:9` or `4:5` matches the downstream video. Two commands return current values for the model these figures describe, Nano Banana 2:

```bash
quickdesign cost nano-banana-2 -r 2K --num 1
quickdesign image models | jq '.data[] | select(.slug=="nano-banana-2")'
```